**How does my Claude organization learn to trust our OIDC identity provider?**

You register the provider as a federation issuer through the Admin API. A federation issuer is an OIDC identity provider whose tokens may assert workload identity for your organization, as part of Workload Identity Federation. Each registered issuer has an ID that starts with `fdis_`.

Check your credential before scripting this: the federation-issuer endpoints take only an access token carrying the `org:admin` scope, in the `authorization: Bearer` header. Console Admin API keys, personal keys and service account keys aren't accepted there. Registration covers trust in the provider, while a separate resource, the federation rule (`fdrl_...`), decides which service account and scopes its tokens map to.